**My backend sits between the browser and Claude. How do I get that effect where the answer types itself out on screen?**

Enable streaming on the Claude API request that your server makes, then forward each text chunk to your client application as soon as it arrives. Users will see the response build up word by word. With the Claude Python SDK, the loop over `stream.text_stream` is where the forwarding belongs:

```python
with client.messages.stream(
    model=model,
    max_tokens=1000,
    messages=messages
) as stream:
    for text in stream.text_stream:
        # Send each chunk to your client
        pass
```

Replace `pass` with whatever code your server uses to push data to the client. Your server doesn't have to hold the chunks until Claude has finished the reply.